Code execution output that vanishes from a Go program's logs after a second tool is added may simply be arriving in a block the program ignores. A switch with only a `BashCodeExecutionToolResultBlock` case skips it. The condition is that some other tool in the request has code execution in its `AllowedCallers`, which is the default for `web_search_20260209` and newer. The missing case in the Anthropic Go SDK is `CodeExecutionToolResultBlock`.

```go
case anthropic.CodeExecutionToolResultBlock:
    fmt.Println("exit:", b.Content.ReturnCode, "stderr:", b.Content.Stderr)
```